**Q: A supplier wrote "8 weeks" for lead time. Good enough?**

A: No, by the standard in the Claude for Manufacturing plugin. The supplier-quote-request skill's bid-comparability reference uses "8 weeks" as its example of what not to accept. It asks for two things in place of a bare figure. First, the lead time should be split into first article and production, each given on its own. Second, it should be stated from a named event, such as receipt of order or receipt of tooling approval, so the starting point of the clock is explicit. The quote request should mandate this format before bids are sent in.